**Q: Two `schema_enforcement_failed` results in a row for the same invoice. Keep looping until Claude gets it, or skip the record?**

Neither. When a retry of a structured outputs request also ends in `schema_enforcement_failed` (a stop reason on models later than Claude 5.5), compare your prompt with your schema first. Both should ask for the same keys and the same values. A prompt that requests `total` while the schema requires `amount_due`, for instance, needs fixing.

If they already agree, log the request or hand it to a person rather than dropping it silently. More attempts might not help, because the input may lack a value that your schema requires, or it may be a case your schema has no way to express.